**API trigger settings: managing routine tokens**

A routine's API trigger settings at claude.ai/code/routines are where bearer tokens for the experimental Claude Code routine fire endpoint are generated and revoked. A routine is a saved configuration on Claude Code on the web, and the token lets a caller start it over HTTP. No public API exists for token management. Generating a new token revokes the previous one, so callers still sending the old value need the replacement. Each token is shown once and cannot be retrieved later.